**Why a single Claude Enterprise user gets blocked after the seat change**

A person capped at $1 can lose access shortly after a Claude Enterprise org migrates from Standard and Premium seats, and a person capped at $0 loses it straight away. Under the old seats, such a cap measured only "extra usage", the settings label for usage credits. A usage-based seat measures everything the person uses against that same carried-over number. The cause of the block is the per-user spend limit.